**Runbook: three branch points before comparing latency changes on the Claude API**

Use this once the current setup (the baseline) has been run on the eval and the five decision rules of a measured latency search are being written: wait and percentile, quality bar, cost limit per task, difference in seconds, and tie-break. Three further matters are settled at the same time.

**Step 1. Decide whether to reserve tasks for the final re-run.** The final re-run is the fresh pass whose numbers get reported.
- If the tasks used for searching and the tasks held back would both be numerous enough for the chosen percentile, tasks can be set aside.
- If either set would fall short, do not split. The final re-run becomes a fresh pass over the same tasks, and the report must say that.

**Step 2. Pin the total concurrency.**
- Choose one value and keep it from the first pass to the last.
- If the lever being tested is concurrency itself, or the number of items per request, time the entire job at the concurrency production uses instead.

**Step 3. Compare the baseline with the quality bar.**
- If it clears the bar, it remains the baseline.
- If it fails, the first job is to find a configuration, meaning a combination of model, effort and thinking, that does clear the bar. From then on that configuration serves as the baseline in place of the original setup.